`MEDIA_DATA_TYPE` is the set of bit flags that names kinds of media in Zoom RTMS, the protocol in which a server sends meeting media to a client. The Zoom plugin for Claude (`partner-built/zoom-plugin` in anthropics/knowledge-work-plugins) defines six flags in the data types reference of its `rtms` skill. Each one is `0x01` shifted left by a different number of places:

```
AUDIO      = 1    0x01
VIDEO      = 2    0x01 << 1
DESKSHARE  = 4    0x01 << 2
TRANSCRIPT = 8    0x01 << 3
CHAT       = 16   0x01 << 4
ALL        = 32   0x01 << 5
```

`DESKSHARE` is the name used for screen share.